**The renewal log for our Claude Enterprise MCP tunnel shows success. Am I done?**

Two jobs remain: putting the new server certificate in use, and repairing the daily renewal.

On Helm, delete every pod that's still in `Init` so that it restarts. Then find out what blocked renewal by reading the logs of the renewal CronJob's failed Jobs and checking the `cert-renew` rule in the egress policy.

On Docker Compose, copy the new certificate from the first host to any hosts you added. Then check the renewal schedule and correct whatever stopped it.

These steps belong to the renewal procedure for installs where the tunnel's setup component issues the certificate.